Each developer on a hospital scheduling app followed a wiki page to set up, by hand, what Claude Code was allowed to do in the project. The team lead wanted one common set of rules, plus a way to rule out certain tools.

Claude Code 0.2.67 (April 17, 2025) provided the common place: shared project permission rules could be saved in `.claude/settings.json`. The wiki page's rules moved into that file.

Version 0.2.82 (April 25, 2025) added support for `--disallowedTools`, the flag for disallowing tools. It also renamed tools for consistency, with `LSTool` becoming `LS` and `View` becoming `Read`, among others. Since the old wiki page still used the earlier names, the lead wrote the new ones when transferring the rules.